Ruby developers on Claude Platform on AWS have beta support inside the main `anthropic` gem, provided that `aws-sdk-core` is installed as well. The workspace is identified in one of two ways: through the environment variable `ANTHROPIC_AWS_WORKSPACE_ID`, or through a `workspace_id:` constructor argument. The Anthropic Ruby SDK class that takes this configuration is `Anthropic::AWSClient`.

```ruby
# With ANTHROPIC_AWS_WORKSPACE_ID set in the environment
client = Anthropic::AWSClient.new
```